**Giving Claude Code tools it doesn't ship with**

Suppose you want Claude Code to look up tickets in an issue tracker, run queries against a database, or drive a web browser. Abilities like these go beyond the built-in tool set, so they have to come from an outside provider: either software that runs locally on your computer or a service hosted elsewhere. Both kinds of provider are called MCP servers, and the protocol that lets Claude Code use their tools is the Model Context Protocol (MCP).